`thread_not_found`, `thread_already_continued` and `thread_continue_in_flight` are the three errors that the SDK thread helper answers with an automatic replay. The helper is the part of Anthropic's SDKs (`client.beta.messages.thread` in Python and TypeScript) that manages a message thread, a beta Claude Messages API feature for keeping a conversation on the server. A replay sends the full conversation, which the helper holds in memory, in a new create request. The helper replays once when it receives any of these errors.